A triage that handles a resume-screening tool and an expense-anomaly flagger alike is what a generic configuration produces, according to the ai-governance-legal plugin in Anthropic's claude-for-legal repository. Three inputs are said to turn it into "a tool that knows your posture": builder or deployer status, the user's red lines, and their requirements of vendors. They matter because triages, impact assessments, vendor reviews and policy-monitor sweeps all draw on one configuration. The `cold-start-interview` skill writes that configuration and offers this reasoning when a user objects to how long setup takes.